After reading a turn's events one at a time, Python code often needs the whole message that those events add up to. With a streaming tool runner (beta) in Claude's Python SDK, the outer `for` supplies each turn's stream and the inner `for` supplies its events. When the inner loop finishes, the assembled message comes from `message_stream.get_final_message()`. This example, whose runner uses `stream=True`, closes with a call to `runner.until_done()` outside both loops.

```python
for message_stream in runner:
    for event in message_stream:
        print("event:", event)
    print("message:", message_stream.get_final_message())

print(runner.until_done())
```